**EKS user here. Can someone show the smallest config that the Claude Managed Agents sandbox chart accepts?**

The `cma-sandboxes` Helm chart for self-hosted Managed Agents (beta) won't install without three settings. Save them as `cma-values.yaml`:

```yaml
platform: eks
egress:
  clusterCIDRs:
    - 203.0.113.10/32
  cmaServer:
    public: true
```

`platform` is `eks` for you, `gke` on GKE, and `generic` on any other cluster. `egress.clusterCIDRs` lists addresses that sandboxes must not reach, so replace the sample with your cluster's Kubernetes API endpoint. `egress.cmaServer.public` is `true` because the Claude API has a public address.

In some cases `egress.clusterIsPrivate: true` takes the place of `egress.clusterCIDRs`. The chart's install guide says when, and it lists other settings that depend on your cluster.